A bike-share operator's fleet agent has a TypeScript dashboard, and its provisioning service is being rewritten in Go. The engineer types `client.beta.vaults.create` from memory into the Go file and needs the matching names.

Vaults in Claude Managed Agents (beta) store credentials that Anthropic manages on the developer's behalf, and the SDKs expose them under the `beta` namespace. Python and TypeScript share identical method names, while Go capitalizes them and uses `New` for create and `Get` for retrieve:

```
Python / TypeScript: client.beta.vaults.create / retrieve / update / list / delete / archive
Go:                  client.Beta.Vaults.New / Get / Update / List / Delete / Archive
```

The Go service therefore calls `client.Beta.Vaults.New`. For the individual secrets inside a vault, the TypeScript dashboard uses `create`, `retrieve`, `update`, `list`, `delete` and `archive` under `client.beta.vaults.credentials`, as Python does.